**Design note: keeping Claude content moderation costs down**

This note records the cost-related choices for a service that moderates user comments through the Claude API with the Python SDK.

*Model size.* The amount of data to be moderated drives model selection. With cost as a concern, a smaller model fits, and Claude Haiku 5.5 is an excellent option on cost-effectiveness. Anthropic's estimate for 1 billion posts per month on Claude Haiku 5.5 is $3,610 USD. Input accounts for $2,860 of that (28,600 MTok at $0.10/MTok), and output accounts for $750 (1,500 MTok at $0.50/MTok). MTok means one million tokens.

*Request shape.* Anthropic's Python moderation examples also pick a Haiku model for lower costs, although the ID they use is `claude-haiku-4-5-20251001`. The variable `assessment_prompt` below holds the complete instructions, the comment and the category list, and all of it travels in one user message:

```python
client = anthropic.Anthropic()

response = client.messages.create(
    model="claude-haiku-4-5-20251001",
    max_tokens=200,
    messages=[{"role": "user", "content": assessment_prompt}],
)
```

*Response format.* For a yes-or-no decision, the prompt requests ONLY a JSON object with three fields. `"violation"` is a Boolean that says whether the message should be moderated, `"categories"` lists the violated categories, and `"explanation"` is optional and appears only when there is a violation. The prompt closes with "Do not include markdown formatting or code fences in your response."

*Open trade-off.* Taking `explanation` out of the response format lowers output tokens even more, at the price of losing the stated reason for each flag. The dollar figures above rest on a batch processing prompt, so actual costs for this service might not match them.